**As an admin for several organizations in wflow.com, what can I do about accounts and roles with the Wflow plugin for Claude?**

Use the plugin's `user-management` skill, which manages users and roles in wflow.com via the wflow MCP. For user onboarding it offers two routes: doing it manually, or going by a template user. Onboarding also works across multiple organizations, which matches your setup.

On the role side, the skill covers creating a role, editing one and auditing one. Delegation is among its tasks as well. Like the rest of the Wflow plugin, it depends on the wflow MCP server.